**`server/discover`**

`server/discover` is an RPC that revision 2026-07-28 added to the Model Context Protocol (MCP) specification under SEP-2575. Servers MUST implement it, and through it they advertise their supported protocol versions, their capabilities and their identity. Calling it is optional for clients. A client MAY call it before any other request to select a version up front, or it MAY use the call as a backward-compatibility probe on STDIO.